**Subjects that do not appear on Desktop and Cowork telemetry**

Some identity provider subjects (`sub` claims) never reach a user's Claude Desktop and Cowork telemetry, even though the remaining attributes arrive as usual. The Claude apps gateway drops a subject that includes a comma, semicolon, equals sign, backslash, double quote or percent sign. The same happens with a space, with any character beyond printable ASCII, and with a percent-encoded length above 255 characters. In each of these cases the missing attribute is `enduser.sub`.